Dev is a consultant working on his own computer, which no company manages. His client gave him a gateway address to sign in through, and the client's network blocks Anthropic's hosts. He wonders whether Claude Code will even get past its first launch.

Normally, first-run setup confirms it can reach `api.anthropic.com` and `platform.claude.com`, and exits with `Unable to connect to Anthropic services` if either fails. On a machine with no managed settings, Claude Code skips that check when the user's own `~/.claude/settings.json` names a gateway with both `forceLoginMethod` and `forceLoginGatewayUrl`. Dev names the client's gateway in that file with those two settings before launching.

Version matters here. Before v2.1.295, Claude Code still ran the check in this case, so Dev needs v2.1.295 or later for the skip to apply.